When a Claude Code slash command needs to report on repository status or analyze commits, the plugin-dev plugin in Anthropic's claude-plugins-official repository suggests putting git output directly into the prompt. The frontmatter carries `allowed-tools: Bash(git:*)`, and the body embeds the output of a git command with the bash execution syntax before asking Claude to analyze and suggest:

```markdown
!`git status`
Analyze and suggest...
```

In the command-development skill's simple examples, this template is Pattern 2, Git Operations.